Circleback, the meeting intelligence platform built on Claude, extends its functionality across all major meeting platforms, according to Anthropic's case study on the company. The examples named are Zoom, Google Meet and Slack huddles. Coverage is not limited to online calls: Circleback also handles in-person meetings, which are captured through mobile apps.